**Reviewing every commit, and the false positive warning**

Running Claude Code on each commit, with the cache check skipped, is possible in Anthropic's claude-code-security-review GitHub Action, but it is off by default. The README warns that pull requests with many commits may see more false positives under this mode. The input that turns it on is `run-every-commit`, which is not required and stays at `false` unless the workflow changes it:

```yaml
run-every-commit: true
```